**Two alerts added in Claude Code 2.1.354**

Two copies of one conversation can't see each other's work, so Claude Code, from version 2.1.354, shows a notice on resuming a conversation in a terminal when another terminal or the desktop app still has it open. A different problem, an oversized memory file, got its own alerts in that version. Going past 200 lines or 25KB exceeds the load limit, which triggers a warning at start-up and a `/status` line about auto memory's `MEMORY.md`.